For the third time this month, a developer at a bike-share operator explains to Claude which BigQuery tables hold trips, what each field means, and that test accounts never count.

That repetition is the raw material for an Agent Skill, reusable instructions in a `SKILL.md` file that Claude reads when relevant. The starting point is an ordinary session with no Skill: work through one analysis by normal prompting with an instance of Claude (called Claude A, the one that helps author the Skill), and notice what information keeps being supplied.

Once the task is finished, pick out the context that would serve similar tasks. For a BigQuery analysis, that could be table names, field definitions, filtering rules such as "always exclude test accounts," and common query patterns. Then ask Claude A to create a Skill that captures the pattern, naming the schemas, conventions and rules to include.